**Q: Checklist please: what does my hosting setup have to handle for a Claude Agent SDK agent?**

Four jobs, whether you run on Docker, Modal or Kubernetes:

1. **Spawn** a container when work arrives.
2. **Route** each request to the container that owns that session. A session is one conversation, with its prompt history, tool calls and results.
3. **Manage lifecycle**, which means killing idle containers and restarting crashed ones.
4. **Persist** session transcripts so that a restart doesn't lose the conversation.

These jobs exist because a Claude Agent SDK agent is a process, packaged in a container with its filesystem, rather than an object inside your web server. Hosts differ in how many of the four they take off your hands.